A university's course-scheduling bot reaches the Claude API through a campus gateway. A test request to `https://code.claude.com/docs`, sent through that gateway, fails with `wrong curve`. The administrator updated the settings for connections arriving at the gateway, saw no improvement, and now considers disabling every older protocol.

The test matters because Claude's certificates, including the one for `api.anthropic.com`, are changing to P-384 keys. On a proxy or gateway, the fix belongs on the outgoing connections. Enable TLS 1.3 there, which is recommended, or enable the P-384 curve, named `secp384r1`.

The change should only add support. Existing TLS versions and curves stay enabled, because switching them off can break connections. After updating the outgoing side, repeat the test request with the same client, gateway, and TLS settings that the bot uses.